**Briefing for front-end engineers: what the shopping agent streams**

The `shopping_agent_runtime` package in anthropics/commerce-agents yields events from `ShoppingAgent.stream_turn`, and the host application renders them. The full list of event types is in `commerce_common/streaming.py`. The following ones shape what a customer sees.

**`ui`** events deliver a component's payload after validation and enrichment.

**`ui_partial`** events deliver that same component earlier, while the call producing it is still streaming. The `eager_partial_frames` setting changes how often these frames go out: it switches them from structural changes to every visible change.

**`tool_call`** events have a `label`, which is the call's `status` line.

**`cart_update`** events follow a write and contain the whole cart.

**`error`** events have two origins. The runtime ends a turn with an `error` event holding a plain notice in three cases: the model declined the turn, the turn went past the context window, or the turn showed nothing. API errors and stream errors are handled differently. They propagate out of `stream_turn`, and the host has to catch them and emit the `error` event itself, as `examples/demo_common/host.py` demonstrates.

**Order of the reply.** The reply's text is the last round of the turn, so it arrives after the components and the chips. Once a turn has used `max_tool_iterations` rounds, its last round runs without tools. A model before 5.5 gets a different loop, in which the turn ends on its chips.